# The chronology in litigation work, and the skill that builds one

A chronology is a dated list of the events in a dispute, set out in the order they happened. The chronology skill, part of the litigation-legal plugin in Anthropic's GitHub repository anthropics/claude-for-legal, calls it "the spine every narrative hangs on." The documents and tasks that the skill names as resting on it are the statement of facts in a brief, reserve memos, settlement memos, deposition prep and witness prep.

The skill gives a short argument for automating the job. Assembling a chronology by hand takes a long time, and structured extraction is something AI does well. It attaches a caveat: garbage in, garbage out.

The skill works from the document sources declared in the plugin's configuration and from files the user uploads. From that material it builds a new chronology or updates an existing one in three moves. It pulls out events that carry dates, removes duplicates, and tags each event for significance against the matter theory. It is intended for requests to turn a production or a matter file into a timeline, including informal ones such as "chron from the production" or "what happened when."

The command is `/chronology`, and its arguments are:

```
[slug] [--format=working|sof|witness-[name]]
```

The slug identifies the matter. The format flag selects among three outputs: `working` gives a working timeline, `sof` gives a statement-of-facts variant, and `witness-[name]` gives a timeline specific to one witness. As with all of the plugin's outputs, the result is a draft for attorney review and is not a legal conclusion.